# Worked example: tracing the messages of one Claude Agent SDK session

This trace follows an agent built with the Claude Agent SDK (TypeScript or Python) on the prompt "Fix the failing tests in auth.ts". A turn is one pass through the agent loop.

Before the first turn, the SDK sends the prompt to Claude, which also receives the system prompt, tool definitions, and conversation history. Your code sees a `SystemMessage` with subtype `"init"` that contains session metadata.

| Turn | What Claude does | What the SDK does |
|---|---|---|
| 1 | Calls `Bash` to run `npm test` | Yields an `AssistantMessage` with the call, runs the command, yields a `UserMessage` with three failures |
| 2 | Calls `Read` on `auth.ts` and `auth.test.ts` | Yields an `AssistantMessage` per call and returns the file contents |
| 3 | Calls `Edit` on `auth.ts`, then `Bash` to re-run `npm test` | Yields an `AssistantMessage` per call; all three tests pass |
| 4 | Answers in text only: "Fixed the auth bug, all three tests pass now." | Yields a final `AssistantMessage`, then a `ResultMessage` |

Turns and messages do not match one to one. Turns 2 and 3 each hold two tool calls, and the SDK yields one `AssistantMessage` for every content block, whether the block is text or a tool call request. A response may also combine text with tool calls.

The `UserMessage` in turn 1 is tool output, not something a person typed. The SDK runs each requested tool and feeds the results to Claude for its next decision.

Turn 4 ends the session because it has no tool calls. The closing `ResultMessage` repeats the final text and adds token usage, cost, and the session ID.